**Q: Full tool list for the iManage Work Connector for MCP?**

The iManage Work Connector for MCP, which connects iManage content to Claude over the open protocol MCP, provides 14 tools. The iManage Work listing in the Claude marketplace names them in alphabetical order:

- `download_document`
- `fetch`
- `get_container_children`
- `get_document_profile`
- `get_document_versions`
- `get_libraries`
- `get_recent_documents`
- `get_recent_workspaces`
- `get_rows_from_csv_document`
- `get_user_information`
- `get_workspace_profile`
- `get_workspace_templates`
- `search`
- `search_workspaces`

Ten of the 14 names begin with `get_`. The remaining four are `download_document`, `fetch`, `search` and `search_workspaces`.